**Warning about whitespace in my hook's command**

*I wrote `"command": "node script.js"` with `"args": ["--fix"]` in a Claude Code hook and got a warning. Are spaces banned in `command`? My Node lives under Program Files.*

Spaces as such are fine. When `args` is set, the hook runs in exec form, and `command` must be only the executable's name or path. A bare name with no path separator that contains whitespace makes Claude Code log a warning, because the spawn will fail: no executable is named `node script.js`. Move the extra tokens into `args`:

```json
{
  "type": "command",
  "command": "node",
  "args": ["script.js", "--fix"]
}
```

An absolute path with spaces, such as `C:\Program Files\nodejs\node.exe`, names a single valid executable and doesn't trigger the warning.